Totalling participant time in a Windows/C++ Zoom Video SDK app, per the Zoom plugin's "Minutes Calculation for Billing" guide, starts from a `std::map` of user IDs to records timed with `std::chrono::system_clock`. Every record, a `ParticipantUsage` struct, has a name, join time, leave time and `hasLeft` flag. Someone who has left is measured to `leaveTime`, and anyone whose flag is false is measured to now. Each span is cast to `std::chrono::minutes` and added up by `calculateTotalMinutes()` on `UsageTracker`.

```cpp
for (const auto& [id, participant] : participants) {
    auto endTime = participant.hasLeft ? participant.leaveTime : now;
    auto duration = std::chrono::duration_cast<std::chrono::minutes>(
        endTime - participant.joinTime
    );
    totalMinutes += duration.count();
}
```